**My OCR pipeline draws Claude's boxes slightly off from the real form fields. Is there a setup that avoids the conversion math entirely?**

Yes: shrink the image on your side before it goes to the Claude API. Claude reports pixel positions in the image it processes, and that is your upload after Claude has resized it to fit the model's native resolution. When that resize happens on the server, the boxes describe a picture you never saw.

If you upload a file that is already at the size Claude would have chosen, your copy and Claude's copy are the same image. The returned coordinates then land on your file one-to-one, with nothing to convert. This is the most reliable of the available approaches; the alternative is rescaling the returned coordinates afterward.